# Worked example: one afternoon with Claude Code cloud sessions

Dana is an Enterprise member working in her own cloud environment after Claude Code 2.1.317 (November 3, 2026) shipped.

**Adding a secret.** Her environment needs a new network secret, and she adds it herself. Version 2.1.316 (October 31, 2026) changed network secrets so that Enterprise members can add and delete them on their own cloud environments. Before that, members could only view them.

**Answering an MCP server.** During the cloud session, a Model Context Protocol (MCP) server asks for some details through a form. A form card appears, and Dana can fill it in or decline. That card came in 2.1.316; previously the request was canceled without the user seeing it. Later the server asks her to visit a link. A link card, added in 2.1.317, lets her open or decline it, where the request used to go unseen.

**A confirmation about her email.** Claude prepares a web tool call that would include Dana's account email address. Claude Code asks first, because 2.1.317 added a check before web or shell tool calls send that address to the network.

**Scheduling the job.** Finally, she uses `/schedule` to turn the work into a cloud scheduled task. The new task receives a connector she never requested. A warning added in 2.1.317 points this out and explains how to remove the connector, and she follows it.